One unusually hard prompt may deserve more effort than the rest of a session. Apple's Foundation Models framework names reasoning levels only up to high, so its named options can't reach Claude's `xhigh` or `max`. Sending no effort leaves the choice to the Claude API, which uses a default level that differs from one model to another. In the beta Swift package Claude for Foundation Models, the way to ask for more on that one request, on a model that accepts the level, is a custom reasoning level: `.custom("xhigh")` or `.custom("max")`, each mapping directly to the Claude effort it names.